**Organization default models in Claude Code**

Organization default models have been supported since Claude Code 2.1.196. An admin sets the default in the org console. A user who has not picked a model personally then sees it in the model menu, opened with:

```
/model
```

There it is labeled "Org default", or in some cases "Role default".